Sessions and scheduled deployments in Claude Managed Agents (beta) treat a removed spending cap differently. Only the deployment, the resource that starts sessions on a cron schedule, allows a cap to be put back afterward. Taking the cap off means sending an empty value in your language: `budget: nil` in Ruby, `Budget = null` in C#, `budget=None` in Python, `budget: null` in TypeScript or `--budget null` on the CLI. In the request JSON this is `"budget": null`.